**A teammate destroyed the key that encrypts our Claude data. Anthropic support must have a backup, right?**

There is no backup on Anthropic's side. With customer-managed encryption keys (CMEK), the key lives in your own key management service (KMS), and Anthropic keeps no copy of it.

Three actions have this outcome: deleting the key in your KMS, scheduling it for deletion, and destroying its key material. After any of them, Anthropic can't recover the data that the key protects, and Anthropic can't undo the action. When the goal is a reversible cutoff, disable the key or revoke Anthropic's access instead, since re-enabling the key or restoring access brings back access to the data.